**Q: New to this. When someone clicks a button in my Zoom Team Chat bot, does my server have to keep polling Zoom to find out?**

A: No, Zoom calls you. According to the Team Chat webhook guide in the Zoom plugin (a partner-built Claude plugin in anthropics/knowledge-work-plugins), Team Chat webhooks are HTTP POST requests that Zoom sends to your chatbot's Bot Endpoint URL, the address you configure for the bot, when specific events occur. Slash commands, button clicks and form submissions are among those events. The guide gives the sequence in four stages: a user acts in Zoom, Zoom sends the webhook, your server processes it, and your server sends a response. For a button click, your code runs when that POST request arrives at the endpoint.